A compaction request, meaning a Claude API call with `"compaction": {"type": "summarize"}` and the `compact-2026-09-04` beta header, may be sent after any completed turn. Its timing belongs to the application. Estimate how large the next request will be, compare the estimate with a limit you pick, and keep that limit below the model's context window. This Python check uses a deliberately low limit; set yours near your real input budget.

```python
COMPACT_AT_TOKENS = 2000

conversation_tokens = response.usage.input_tokens + response.usage.output_tokens
should_compact = conversation_tokens > COMPACT_AT_TOKENS
```